For a coding bootcamp's homework reviewer, a developer sketches a tidy routine: open an empty session, then loop over everything the agent needs and attach each item. The list holds a grading rubric, the student's GitHub repository and the agent's memory store for that student.

Claude Managed Agents (beta) allows that loop for only two of the three, because the moment of attachment depends on the resource type. The rubric is a `file` and the repository is a `github_repository`; both can join an existing session through AddResource, `POST /v1/sessions/{session_id}/resources`. A `memory_store` attaches at session-create time only, so it must leave the loop and go into the CreateSession request (`POST /v1/sessions`).

One exception limits the loop further: self-hosted environments reject `file` and `github_repository` resources. Raw requests carry `anthropic-beta: managed-agents-2026-04-01`.